**MCP tunnel compromise response: intruders, unknown credentials and failed revokes**

The Claude Enterprise MCP tunnel compromise response shuts a tunnel down and replaces it. Beyond exposure of a private key or of both a connect token and a setup token, it applies when:

- You suspect an intruder in a cluster or host running the tunnel stack, or in an Owner's account or session.
- You checked the certificate authority (CA) fingerprint of each install, and nobody can account for a CA or token on the tunnel.
- You failed twice to revoke a leaked token.

When no compromise case fits, follow the leaked-token response instead.